**Q: Collaborate mode has full meeting APIs, so I assume my Zoom App gets the Layers APIs there too?**

No. `inCollaborate` has Meeting APIs and User APIs but no Layers APIs. The Zoom Apps SDK reference in the partner-built Zoom plugin, in Anthropic's knowledge-work-plugins repository, gives Layers API availability for each running context, meaning each surface of the Zoom client where an app can be loaded:

| Layers APIs | Running contexts |
|---|---|
| Available | `inMeeting`, `inWebinar`, `inImmersive` |
| Camera only | `inCamera` |
| Unavailable | `inMainClient`, `inCollaborate`, `inPhone`, `inChat` |

Collaborate mode thus shares its lack of Layers support with the main client panel, Zoom Phone and Team Chat. In `inCamera`, the virtual camera overlay, support is restricted to the camera.